**A plain-text document block with citations (Claude API, Python)**

A document block carries a document to Claude inside a message. This one sends plain text and asks for citations, which are quotes from the document along with their locations:

```python
{
    "type": "document",
    "source": {
        "type": "text",
        "media_type": "text/plain",
        "data": returns_policy,
    },
    "title": "Returns policy",
    "citations": {"enabled": True},
}
```

The `source` object has type `text` and media type `text/plain`, and its `data` value is the document's text as a string. The `title` shows up in each citation that Claude's answer includes.